Marcus is writing a one-page guide for new recruiters at his staffing team, and he wants to list by exact name each workflow that comes with the Claude add-on for their hiring system.

The Greenhouse plugin in the Claude marketplace lists six skills under "What's included": `brand`, `candidate-debrief`, `candidate-status`, `configure`, `daily-brief` and `interview-week`. For his guide, Marcus can pair each name with its job. The `configure` skill sets up the plugin, `daily-brief` builds a recruiter's morning brief, and `interview-week` shows the next 7 days of interviews. The `candidate-status` skill locates a candidate across Greenhouse applications, while `candidate-debrief` compiles an evidence brief for one candidate from scorecards. The `brand` skill gives anything shown beyond plain prose the Greenhouse look.